`agent.thread_message_received` is the event that carries an advisor's advice to the primary thread in Claude Managed Agents (beta). Every consultation runs in a thread the platform spawns, named `anthropic.advisor`, which terminates itself once done. On the delivery event, that reserved name is found in `from_agent_name`. On the advisor thread's lifecycle events, such as `session.thread_created`, the same name appears in `agent_name`.